Front-end developer Mei keeps six terminal tabs open. One holds her overview of Claude's background jobs, and she flips to it every couple of minutes just to see if anything is stuck waiting for her.

The tab's title already answers that. While Claude Code's agent view is open, the terminal tab title shows how many sessions are awaiting input. Agent view is the research preview screen, started with `claude agents`, that lists background sessions. With two sessions waiting, the title reads:

```text
2 awaiting input · claude agents
```

When none need her, it reads:

```text
claude agents
```

Mei can leave agent view open in its tab, work elsewhere, and switch over once a count appears. The count shows only while agent view is open.